**Separating built-in tools from MCP tools in Claude Code telemetry**

Permission decisions in Claude Code can be grouped by where the tool came from, because every `claude_code.tool_decision` OpenTelemetry event states it. The CLI's own tools are labeled `"builtin"` and MCP servers in general are labeled `"mcp"`. A third label, `"sdk_host_builtin_mcp"`, applies in sessions owned by Claude Desktop to servers that the app provides in-process, which includes connectors and servers the user added there. No other values occur in this attribute, which is named `tool_source`.